**What is the Zip listing I keep seeing in the Claude Marketplace?**

It is a plugin that links Claude to Zip, a procurement product. The listing sits at claude.com/marketplace/plugins/zip and describes Zip as "the AI for Procurement platform," which is the listing's own wording. With it, a user can look up five kinds of things in Zip directly from Claude: purchase requests, approvals, vendors, purchase orders and invoices. The page offers an "Add to Claude" button. In practice, someone who wants to find a particular purchase order or check an invoice held in Zip can ask for it while working in Claude.